`/plan-payroll` is a skill in Claude's Small Business plugin, available with a Pro, Max, Ultra, Team or Enterprise plan. It checks that there will be cash for payroll, drafts reminders for overdue invoices and gets the payroll run ready for the user to submit. It does so by running three of the plugin's other skills: `cash-flow-snapshot`, `invoice-chase` and `payroll-prep`.